Two outcomes matter equally to a respiratory trial's steering committee, and members also want formal tests on a few lesser ones. Their project manager asks how the protocol should set all of this out. The statistical hypotheses section (9.1) drafted by Anthropic's clinical-trial-protocol skill treats the two cases separately.

When a trial has multiple primary endpoints, the protocol states hypotheses for each one and specifies a multiplicity adjustment. For key secondary endpoints, the requirement applies if formal testing is planned: the protocol states their hypotheses and specifies whether testing them is conditional on the primary endpoint being significant. The committee's draft would therefore carry two sets of primary hypotheses, a named adjustment, and an explicit statement on whether the secondary tests depend on the primary result.